EFS onboarding for an organization's own use on Claude Platform runs in three steps. First, apply for Enterprise Frontier Safeguards if the Programs page in the Claude Console (platform.claude.com/settings/programs) doesn't list it. Second, after Anthropic confirms that the organization is eligible, an Organization Admin accepts the terms from that same page. Third, follow the EFS setup guide for your platform. EFS is the beta Zero Data Retention offering for Claude's most capable models.